A developer building a travel-planning assistant trims long chats with a home-made step: her code writes a recap of the old messages, puts it first, and keeps the last few turns, including Claude's thinking blocks. The kept reasoning no longer passes validation.

The cause is preserved thinking. Models that have it, such as Claude Fable 5.1, run a prefix check that compares each returned thinking block with the conversation that produced it. Her recap took the place of the messages that the thinking followed, so the check fails.

The fix is to let the Claude API write the summary through compaction, which is in beta under the `compact-2026-09-04` header and is requested with `compaction={"type": "summarize"}`. The check accepts a summary written by the API. The kept thinking then stays valid if compaction ran on a preserved-thinking model, the kept turns follow unchanged, and `system` and `tools` stay the same.